**How to derive Create, Update and entity schemas the Canopy way**

The Canopy build plan (`prompts/canopy/BUILD_PLAN.md` in Anthropic's archived riv2025-long-horizon-coding-agent-demo repository) specifies Zod schemas for a project management app. For projects, issues and sprints it builds three variants from one base. These steps reproduce the method.

**1. Write the Create schema with the input fields.** `CreateProjectSchema` requires a `name` of 1 to 100 characters and a `key` of 2 to 10 uppercase letters, checked by `/^[A-Z]+$/`. Its optional `color` must be a six-digit hex code matching `/^#[0-9A-Fa-f]{6}$/`. `CreateSprintSchema` requires a `projectId` and a `name` of 1 to 100 characters, and leaves `goal`, `startDate` and `endDate` optional.

**2. Call `.partial()` to get the Update schema.** This makes the Create fields optional. Projects stop there, while issues and sprints chain `.extend()` to add fields. `UpdateIssueSchema` gains optional `status`, `sortOrder`, `resolvedAt` and `timeSpent`.

```typescript
export const UpdateProjectSchema = CreateProjectSchema.partial();

export const UpdateSprintSchema = CreateSprintSchema.partial().extend({
  status: SprintStatus.optional(),
});
```

**3. Extend the Create schema and merge timestamps for the full entity.** `TimestampFields` supplies `createdAt` and `updatedAt`, both `z.string().datetime()`.

```typescript
export const ProjectSchema = CreateProjectSchema.extend({
  id: z.string().uuid(),
  issueCounter: z.number().int().default(0),
  isArchived: z.boolean().default(false),
  settings: z.record(z.unknown()).default({}),
}).merge(TimestampFields);
```

The other two entities follow the same form. `SprintSchema` adds an `id`, a `status` that defaults to 'future', an optional `completedAt` and a `velocity` that defaults to 0. `IssueSchema` adds `id`, a string `key` such as "CAN-123", `status` (default 'todo'), `reporterId`, `sortOrder` (default 0), an optional `resolvedAt` and `timeSpent` (default 0).